**Release runbook: shipping tool changes while Claude conversations are still open**

Use this runbook for an agent on the Claude API that replays `thinking` blocks to a model running the preserved-thinking prefix check, such as Claude Fable 5.1. The check verifies that the conversation before each block is unchanged, and tool definitions are part of what it compares.

**Step 1. Sort each change in the release.**

| Change | Effect on thinking already minted |
|---|---|
| Fixing a typo in one tool's description | Invalidated |
| Altering a tool's `input_schema` | Invalidated |
| Listing the same tools in another order | None |
| A `defer_loading: true` tool not yet referenced | None, until something references it |

The first row surprises many teams. A tool is compared as a whole (name, description and `input_schema`), so a wording fix on a single tool invalidates every block produced before it.

**Step 2. Pin open conversations.** Each conversation keeps the tool text that it began with for as long as it lives. New text goes only to new conversations. Tools that must appear or disappear partway through are added or withdrawn by reference.

**Step 3. Handle definitions that cannot wait.** With the `inline-tools-2026-09-15` beta, append a `tool_addition` that carries the new definition. Earlier content is left as it was, and the earlier thinking survives.

**Step 4. Watch after deployment.** Look for `prefix_binding_mismatch` with `pattern=tool_schema_changed`. It means that an edited definition reached a conversation already in progress. Compare the description as well as the schema with what that conversation started with, because the API uses this one word for either edit.

**Step 5. Recheck deferred tools.** Once a `defer_loading: true` tool has been referenced, it is inside the comparison, and its text needs the same pinning as any other tool's.